Talking with a collaborator about a research project goes through four topics in one planning workflow: a short overview, the place for that person's expertise, how risks will be mitigated and what impact the work could have. The matching outputs are the 1-page summary (Skill 8), the parameter work (Skill 4), the risk mitigation plan (Skill 2) and the impact assessment (Skill 3). Skill 9, the Meta-Framework of the scientific-problem-selection skill in Anthropic's bio-research plugin (knowledge-work-plugins repository), makes this recommendation.